Lucía is building a Zoom server for a language school. Her clients are created and her credentials are in place, but she doesn't yet know where to put the code that reacts to Zoom events, or how to call Zoom back.

The `rivet-sdk` skill in the partner-built Zoom plugin for Claude addresses both in its lifecycle pattern for Zoom Rivet, a Node.js server framework for Zoom integrations. Step three is registering event handlers, either with `webEventConsumer.event(...)` or with shortcuts. Step four is implementing API calls through `client.endpoints.*`. The two halves match what Rivet bundles: webhook event consumption for what arrives from Zoom, and typed REST API endpoint wrappers for what the server sends. For endpoint semantics and request payload details, the skill chains to the plugin's `rest-api` skill.